**Annotated listing: a TypeScript `execute` override, piece by piece**

This listing extends `MyBrowser`, a driver class of your own for the browser toolset (beta) in the Anthropic TypeScript SDK. A driver operates the browser, and each action that Claude can request is called a member. `log` and `redact` are your own code.

```typescript
import type { BetaToolsetCallContext } from "@anthropic-ai/sdk/helpers/beta/toolsets";
import type {
  BetaBrowserMemberInput,
  BetaBrowserMemberName
} from "@anthropic-ai/sdk/resources/beta";

class HookedBrowser extends MyBrowser {
  protected override async execute(
    ctx: BetaToolsetCallContext,
    name: BetaBrowserMemberName,
    input: BetaBrowserMemberInput
  ) {
    log.info(`${ctx.toolUse?.id ?? "-"} starting ${name}`);
    const result = await super.execute(ctx, name, input);
    return name === "get_page_text" ? redact(result as string) : result;
  }
}
```

**Imports.** The three types come from two paths. The context type lives under `helpers/beta/toolsets`, while the member name and input types live under `resources/beta`.

**Signature.** The method is declared `protected override async` and takes the context, the member name and the input, in that order.

**First statement.** It precedes `super.execute`, which makes it a before hook. `ctx.toolUse?.id ?? "-"` yields the call ID, or a dash when there is none.

**Last statement.** Following the awaited parent call, this is the after hook. It holds the member's result and can hand back something different. Here the text from `get_page_text` passes through `redact`, and all other results are returned as they came. Python expresses the same line as `return redact(result) if name == "get_page_text" else result`.

**Refusing.** To turn a call down from inside this method, throw `ToolError`. Python code raises it.

**Consequence of the override.** The SDK now treats every member as implemented. Any member that `MyBrowser` cannot serve must be disabled through the `configs` constructor option before `HookedBrowser` is put to use.